**`claude install` and `claude update` with server-managed settings**

`claude install` and `claude update` don't show Claude Code's security approval dialog for server-managed settings; before v2.1.246, Claude Code tried to show it during them. Each command runs with the last-approved settings, and the dialog waits for the next interactive session. The exception is when Claude Code waits for the settings fetch at startup, as on a Claude apps gateway deployment or with this set:

```json
{
  "forceRemoteSettingsRefresh": true
}
```

The dialog then appears during the command, and an install run from a pipe fails with `Raw mode is not supported`.